**Q: What's `mcp-proxy.anthropic.com`? I never set up any MCP servers in Claude Code, so I figured I wouldn't need it.**

That host carries traffic for MCP connectors from claude.ai, including connectors that an organization administrator configures. Claude Code routes connector traffic through this proxy, and connectors are enabled by default for users who authenticate with claude.ai, so the host can apply even if you added nothing yourself.

To use the connectors, allowlist `mcp-proxy.anthropic.com` in your proxy and firewall. To stop Claude Code from fetching them, use the `disableClaudeAiConnectors` setting, or set this variable before launch:

```bash
export ENABLE_CLAUDEAI_MCP_SERVERS=false
```